A small team running a recipe-planning app built its meal suggestions on Claude Opus 5.5 shortly after launch. Now they are scoping a second feature, a pantry assistant, and the lead developer wonders whether to copy the same model choice or whether something has replaced it.

Claude Opus 5.5, released September 22, 2026, is now a legacy model. Its lifecycle status reads "Active (legacy)", which means it is still available, so the meal suggestions calling `claude-opus-5-5` can keep running. The current Opus model is Claude Opus 5.6, and Anthropic recommends that users of Opus 5.5 consider migrating to it.

For this team, that points to starting the pantry assistant on Claude Opus 5.6 and scheduling a move for the older feature. Anthropic provides a migration guide covering what changes when going from Claude Opus 5.5 to Claude Opus 5.6.